### How long do session transcripts stick around?

*New here. When a Managed Agents session pauses at its spend cap, is the transcript wiped? And does zero data retention apply?*

The transcript stays. Sessions in Claude Managed Agents (beta) are stateful resources, and their transcripts persist until you delete them. A session that reaches its budget pauses and goes idle rather than terminating.

Managed Agents, session budgets included, is not eligible for zero data retention (ZDR). There is one exception: self-hosted Managed Agents under Legacy ZDR.

This data-handling status applies to these endpoints:

- `/v1/agents`
- `/v1/sessions`
- `/v1/environments`